On a break between deliveries, Rosa tried to pull up her month of Claude activity on her iPhone. She has a Pro plan with memory on, but Settings showed no such entry.

She is looking for Reflect, Claude's monthly recap on Free, Pro, Max and Ultra plans. On iOS and Android, the first step is to update the Claude app to its newest version. On iPhone and iPad, the recap needs iOS 26 or later for now. To open it on the phone, she taps the menu button at the top left, taps her picture or initials at the bottom of the menu, then taps "Reflect."

On the web and Claude Desktop, in the updated Settings layout, the recap is under **Settings > Wellbeing**. It isn't on every account yet, so it may still be missing after an update.